The Admin Console's Claude Code settings began to apply to local Code sessions in Claude Desktop v19.56994.1 (2026-12-22), in third-party (3P) deployments. Sessions use the hooks and restrictions saved there, unless a computer's own Claude Code managed settings keep them out. If the console sets `allowManagedHooksOnly`, the hooks of plugins from Claude Desktop stop, and an admin has to add them to the console.